**Questions and answers: existing Claude projects moving to the new version (beta)**

**Whose projects are being moved?**
Anthropic has started moving existing projects to the new version for some Pro, Max, and Ultra users. Other existing projects in chat and Cowork remain on the current version for now and will be moved as the rollout expands.

**Will I lose anything?**
No. The move loses and deletes nothing. Instructions, files, the full chat history, and scheduled tasks all come along, and you pick up where you left off.

**Will I be told in advance?**
If you have used an existing project within the last 30 days, Anthropic emails you before moving your projects.

**Can I delete the original project once I have the new one?**
Keep it, even if you only intend to work in the new one. Deleting the original permanently deletes its chats, and those chats disappear from the new project too.

**I'm on Max and don't see the new version. What can I do?**
The beta is rolling out in stages on Pro, Max, and Ultra plans in chat, Cowork, and Claude Code. If it hasn't reached you yet, join the waitlist.

**Does the version matter for Claude Duet?**
It does. Claude Duet can work with your projects, and you decide which ones it sees, but it can't message a classic project, meaning one on the older version.